A developer maintains an IT helpdesk product in two parts: a quick-answer chat box that calls the Messages API through an SDK, and a ticket-working assistant built on Managed Agents. Having given the chat box a list of backup models for declined questions, she hopes the same client setting will rescue the assistant too.

It won't. The setting is client-side fallback, a beta SDK middleware (code that runs around each request) that retries a refused request on the next model in a list, and it is available only on the Messages API. The chat box qualifies as long as it calls the SDK's beta Messages methods, such as `client.beta.messages.create` in Python.

Managed Agents falls outside that scope. For the ticket assistant, she has to handle the refused turn separately, since the middleware on her client will not move it to another model.